A freelance technical project manager has just joined a client's team and has no access yet to their ticket system, calendars or chat. The next work cycle starts tomorrow, and she needs to know whether planning help is possible with nothing linked up.

It is. The `/sprint-planning` skill in Anthropic's product-management plugin (repository anthropics/knowledge-work-plugins) has a standalone mode that always works, with no connected tools. In that mode it defines sprint goals and success criteria, estimates team capacity while accounting for PTO and meetings, scopes and prioritizes backlog items, identifies dependencies and risks, and generates a sprint plan document. Since the backlog can be pasted or described instead of pulled from a tracker, she can run `/sprint-planning` with a sprint name or date range and supply the team's details herself.